**Q: My server exposes a huge tool list and long outputs. In the terminal MCP Inspector, can I narrow the list and get a result out into a file?**

Yes to both. In the MCP Inspector TUI, press `c` to connect to the selected server (`d` disconnects). Press `/` to filter whichever list you're viewing; `Enter` keeps the filter applied and `Esc` clears it.

For long content, `+` opens the details pane full screen. Inside a details dialog, `y` copies the value and `w` saves it to a file. The `w` key also saves a tool's result, which covers your second need: run the tool, then press `w` to write its output to a file.